Some choices are large, visual or structural and hard to express as plain text. One way to hand them to Claude is to set them through controls in a single HTML file, watch a live preview update beside those controls, and press a copy button to take the resulting prompt back into the conversation. Self-contained explorers of this kind are called playgrounds, and they are what the playground plugin in anthropics/claude-plugins-official on GitHub produces.